# How an interrupted step appears in Claude traces

Suppose an application sends a `user.interrupt` event and a step stops partway. That step neither finished nor failed, so its OpenTelemetry span, whether from the Claude API or the Anthropic SDK, is left with its status unset. The other two outcomes each have a named status: a step that fails is marked `ERROR`, and a step that runs to completion is marked `OK`.